Priya, a former physiotherapist, has confirmed through interviews that clinics struggle to track patients' home exercises. She now plans three months of heads-down coding and assumes the research part is finished.

Anthropic's guide "The Founder's Playbook: Building an AI-Native Startup" says it is not. Many founders treat the minimum viable product (MVP) stage as a construction phase, but the guide calls it "still fundamentally an evidence-gathering exercise." What changes is the subject of the evidence. Earlier, Priya was learning about the problem space; now she is learning about her solution.

The question she has to answer is whether a real, identifiable group of people finds the product valuable enough to use it, return to it, pay for it, and/or tell others about it. In her case that means watching what actual clinics do with her first version.